Scripting spend limits or plugins through the Claude Admin API is not possible for a Claude Console (Claude Platform) organization. The same is true of groups, custom roles and Claude Academy enrollments, and of project tags and Claude Tag, both of which are in beta. Each of these endpoint sets is offered to just one organization type, which is Claude Enterprise (claude.ai).